# Streaming and Fast mode stay out of Claude batches

Results of a Claude batch are delivered as one file, which leaves nothing to stream. Batches also run asynchronously, so tuning synchronous latency, the purpose of Fast mode, has no role. A Messages request being moved into a batch therefore needs its streaming and Fast mode settings removed. In the Message Batches API, `stream: true` and the Fast mode parameter `speed` each cause a validation error.